The Claude for Word add-in offers the editing and redlining experience announced on December 16, 2026 on four plans: Pro, Max, Team, and Enterprise. In that experience, Claude works through a counterparty's markup, returns each edit as a tracked change when tracked changes mode is on, and lists those changes in one place for the user to accept or reject.